Every morning an operations analyst pulls token usage up to the current moment, and the most recent hours always look suspiciously low. The Claude API's Get Token Usage By Dimension endpoint (`GET /v1/organizations/analytics/usage`) tells him how far the data reaches. The response's `data_refreshed_at` field is the RFC 3339 timestamp of the export the response was served from. It works as a watermark: data beyond it is incomplete. For stable results he sets the `ending_at` query parameter to that value or earlier. His script should also handle a null `data_refreshed_at`, which means that no export yet covers any part of the requested range. In that case `data` is empty, so an empty list there doesn't mean zero usage.

An Admin API key or a `read:analytics`-scoped key is required. The endpoint is in beta and closed to organizations with HIPAA readiness enabled.